Handing a half-written answer from `claude-opus-5-5` to `claude-opus-4-8` in the Python SDK means dropping `tool_use` blocks, trimming the last text block and wrapping the rest as an assistant turn. The `continuation` function does this for fallback credit, a Claude Messages API beta.

```python
def continuation(content):
    blocks = [block for block in content if block.type != "tool_use"]
    if blocks and blocks[-1].type == "text":
        blocks[-1] = blocks[-1].model_copy(update={"text": blocks[-1].text.rstrip()})
    return {"role": "assistant", "content": blocks}


details = response.stop_details
if details and details.type == "refusal":
    token = details.fallback_credit_token
    if details.fallback_has_prefill_claim:
        messages = [*messages, continuation(response.content)]
    response = send("claude-opus-4-8", messages, token)
```

`send` wraps `client.beta.messages.create` with `betas=["fallback-credit-2026-07-01"]` and the token. Only a true prefill claim adds the turn.